A team running a recipe and meal-planning assistant on the Claude API sees two records saying an Anthropic employee looked at a message, each with a different stated reason. The developer wants to write tooltips that explain the difference.

These records come from Access Transparency, which writes an `anthropic_access` activity to the Compliance API Activity Feed for each human view of covered content. The `reason_code` field says why, and two codes describe viewed content:

- `safety_review`: the content was viewed as part of a usage-policy or safety investigation.
- `incident_response`: the content was viewed while investigating an incident affecting your organization.

The first tooltip should therefore mention a policy or safety investigation, and the second an incident that affected the team's own organization. The `resource_details.id` field, which can be null, identifies the content accessed.